After sending a `fallback_credit_token` with a Claude beta Messages API request, a developer can check what became of it, provided the request was not a batch item. A batch item takes the token without using it and returns no outcome object. For a non-batch request that carried the token, the outcome is always reported, whichever of the two redemption modes applied, while a request without a token gets none. The outcome arrives as a `BetaFallbackCreditUsage` object in the nullable `fallback_credit` field of `BetaUsage`.

```
fallback_credit: BetaFallbackCreditUsage or null
```